The HTTP layer of Anthropic's Python SDK changed libraries in version 1.0. Earlier versions were built on httpx, and the 1.0 release replaced it with a fork of that same project, one that Anthropic calls maintained and API-compatible. The fork is named httpx2. This swap is one of the changes in Python SDK 1.0, a breaking release whose migration guide shows before-and-after snippets for each change.